**Q: From what I remember, the initiating-coverage skill usually gives DCF the biggest weighting band and precedent deals the smallest. Is that accurate?**

Yes. The Task 3 valuation workflow in the equity-research plugin of Anthropic's anthropics/financial-services repository lists typical weights for blending methods into a price target. Discounted cash flow (DCF) analysis gets 40-60%, moving higher when forecasts are reliable. Trading comps, the multiples of comparable companies, get 25-40% and reflect market sentiment. Precedent transactions get 10-25%, staying lower unless M&A is likely. The workflow presents these as typical ranges, and its quality checklist asks that the chosen weighting be explained and appropriate.